**Two kinds of pause, only one of them free**

Compare two quiet stretches in a Claude Managed Agents (beta) session with async tools, the mode where agent-written scripts make the tool calls. In the first, the agent waits on a script or on a server-run call, the session stays `running`, and the time adds up. In the second, the only thing left is a call that needs an answer from your client, the session has gone idle, and the time adds nothing. If other work were still going, the second case would not be free. The quantity that grows during `running` is session runtime.